# Permission checks and trust in Claude Code 2.1.326

Claude Code 2.1.326, released on November 16, 2026, changed several of the points at which Claude Code decides whether something may run, or tells you what is about to load.

**Opening a folder.** The folder trust prompt appears at launch and when you change folders with `/cd`. In both places, 2.1.326 made it name the project settings files that Claude Code will load. The launch version of the prompt gained one more thing: it marked the files that run commands.

**Running a command.** Bash permission checks became stricter. Some commands began to ask first, and where no one can answer the question, they were refused. Code Mode received a matching change to its permission checks, so more sandboxed commands either asked or were refused.

**Rewriting a tool call.** A PreToolUse hook answers a tool call, and it can supply a rewritten input in `updatedInput`. The release improved how that rewrite is kept when more than one hook answers the same call, and the rewrite ran in more cases as a result. The error for a PreToolUse hook that exits with code 127 was also reworded to say that the hook's check may not have run.

**Working inside the sandbox.** On Linux, Claude's sandbox instructions were extended to explain that a server is reachable only from the command that started it. A server launched by one sandboxed command is therefore not something a second, separate command can connect to.

To see whether your installation includes these changes, run:

```
claude --version
```